"I asked for the sign-in email and still can't get in," a sales rep tells Kofi, who administers Claude for a small software company. Kofi wants to see how far the rep actually got.

Anthropic's Compliance API tracks magic link sign-ins, in which a user signs in through an emailed link, with three activity types:

- `magic_link_login_initiated`: a user requested a magic link sign-in email.
- `magic_link_login_succeeded`: a user signed in with a magic link email.
- `magic_link_login_failed`: a magic link sign-in attempt failed.

```
GET /v1/compliance/activities?activity_types[]=magic_link_login_initiated&activity_types[]=magic_link_login_succeeded&activity_types[]=magic_link_login_failed
```

Some sign-in and failed sign-in activities apply to several organizations and are copied to each. A key restricted to one organization returns its copies; a parent organization's key never returns copies.